**How to prepare a schema file for a cURL call to the Claude API**

Suppose a repository holds a JSON schema describing a meeting request, and you want Claude's reply to match it. Structured outputs, a stable Claude API feature, make the response follow a schema sent with the request. A schema stored in a file is sent as plain JSON.

1. Give every object `"additionalProperties": false`.
2. Compare the file with the structured outputs schema rules. They say which JSON Schema features are supported, and they also deal with property order and schema compilation. Delete unsupported features, because they return a 400 error.
3. Strip keywords that JSON Schema itself doesn't define, such as OpenAPI's `nullable`.
4. If the file is large or elaborate, check it against the complexity limits, which belong to the same set of rules.
5. Place the result in `output_config.format`.

```bash
curl https://api.anthropic.com/v1/messages \
  -H "content-type: application/json" \
  -H "Authorization: Bearer $(ant auth print-credentials --access-token)" \
  -H "anthropic-version: 2026-10-21" \
  -d '{
    "model": "claude-opus-5-6",
    "max_tokens": 1024,
    "messages": [
      {"role": "user", "content": "Extract the meeting: budget review, Room 4."}
    ],
    "output_config": {
      "format": {
        "type": "json_schema",
        "schema": {
          "type": "object",
          "properties": {
            "topic": {"type": "string"},
            "room": {"type": "string"}
          },
          "required": ["topic", "room"],
          "additionalProperties": false
        }
      }
    }
  }'
```

The `Authorization` header here carries the access token from a CLI sign-in; a CI job would use a Workload Identity Federation token instead.

With cURL, the cleanup is manual. The Claude SDKs offer helpers that transform schemas, so some of it can move into code. In the Rust SDK, for instance, `anthropic::json_schema::transform()` takes constraints that the API doesn't support and moves them into field descriptions when you pass the schema through it before sending.